The admin login shown here lets you bootstrap Workload Identity Federation with Terraform itself:

```bash
ant auth login --profile admin --scope org:admin
```

A pipeline that runs the Anthropic Terraform provider against the Claude API depends on three objects: a service account, a federation issuer and a federation rule. After an organization admin signs in with this command, a configuration that declares those three objects can be applied a single time at a terminal to create them.